# Reading an agent log: three entries that look like bugs

An on-call engineer reviews logs from an agent running `claude-fable-5-1` (Claude Fable 5.1) on the Claude API. Each entry traces to behavior described in the September 1, 2026 release.

**Entry 1: a 400 error on the extraction step.** The logged request contained:

```json
{"tool_choice": {"type": "tool"}}
```

This one needs a fix. Neither Claude Fable 5.1 nor Claude Mythos 5.1 supports `tool_choice` type `tool` or `any`. Types `auto` and `none` behave as before. The step wanted tool inputs that conform to a schema, which strict tool use or structured outputs guarantee.

**Entry 2: `thinking` blocks with an empty `thinking` field, mixed with short sentences.** This is expected. The agent sets `thinking.display` to `"updates"`, a beta value enabled by the `thinking-display-updates-2026-08-18` header. Reasoning is returned empty, as with `"omitted"`, while the brief progress updates written between tool calls arrive as text. Claude Fable 5.1, Claude Mythos 5.1, and Claude Fable 5 write them, with no more than one `thinking` block before a tool call.

**Entry 3: dropped blocks listed in `input_transformations`.** The field appears because the agent sends the `thinking-binding-controls-2026-08-01` beta header, which reports dropped thinking blocks there. The log shows a switch to Claude Fable 5 just before this request. Blocks from Claude Fable 5.1 or Claude Mythos 5.1 are preserved only for the model that produced them or a newer one, so the API dropped them on replay to the earlier model.

A drop can have another cause. The same header enables `prefix_mismatch_behavior`, which selects whether blocks that fail Claude Fable 5.1's check for unchanged preceding content are rejected or dropped.